A script that stops and waits for someone to type an answer never finishes when an agent runs it; it hangs indefinitely. The cause is the shell: agents operate non-interactively, so a password dialog, a confirmation menu or a TTY (terminal) prompt such as `Target environment: _` gets no reply. This is why avoiding interactive prompts is a hard requirement, imposed by the agent execution environment, for scripts bundled in Agent Skills.